A signal-audit workbook is a spreadsheet that Claude Opus 5.5 builds to show which screening criteria actually predict success. The data for it is optional context in a learning conversation and comes as a CSV or XLSX file of screening or pipeline data. Candidate records, interview scores, hiring decisions and outcomes are suitable contents. Hiring is not the only fit, since any data where a signal is used to screen or sort a population also qualifies.